**Worked example: one member's workspace access through three organization roles**

Claude Platform has two layers of roles. An organization role (such as user, developer, billing, or admin) applies to the whole organization, and a workspace role applies inside one workspace. Consider Priya, in an organization that has created workspaces named Research, Staging, and Production.

**As a developer.** Organization users and developers must be added to each workspace by hand. An admin adds Priya to Research and can pick from four roles: Workspace Admin, Workspace Developer, Workspace Limited Developer, or Workspace User. She is given Workspace Developer. Workspace Billing is not an option, because that role is only inherited from the organization `billing` role.

**Promoted to billing.** Promotion to an admin or billing role brings automatic access to all workspaces, so Priya can now reach Staging and Production too. Billing members get the Workspace Billing role automatically, just as organization admins get Workspace Admin everywhere.

**An attempted restriction.** A colleague wants Priya taken out of Production. That cannot be done while she is a billing member: organization admins and billing members cannot be removed from workspaces, and their workspace roles are fixed. One exception exists, which is that a billing member can be upgraded to Workspace Admin. Any other change starts with her organization role.

**Demoted to user.** Priya now loses access to all workspaces except those where a role was assigned manually. She keeps Research and loses Staging and Production.